Weekly check-ins with pilot teams are a recommendation of Anthropic's legal adoption roadmap for Phase 2, the stage when champions run real workflows with Claude. The roadmap's reason is that they surface edge cases fast, and it gives citation hallucination and jurisdiction-specific variations as examples. Those running the rollout want to hear about such issues while they are still fresh.